**Whose budget pays for the conversation**

Gwen, a finance partner, is forecasting what her company's use of Claude in Slack will cost. Some staff ask their questions in team channels while others message Claude privately, and she has put both into one line of her spreadsheet.

Claude Tag bills the two differently, so she needs two lines. Usage in a Slack channel bills to the organization; there Claude acts as its own service accounts with the access an admin applied. Usage in a one-to-one direct message (DM), from a user who has connected a Claude account, bills to that user's seat rather than the organization's service key, and the session runs on the user's own claude.ai account.

Group DMs that include Claude belong with the channels in her forecast, since that work also bills to the organization.